Putting a key directly in code is one of the supported ways to configure a Claude API client in C#, and it can be mixed with configuration from environment variables like `ANTHROPIC_API_KEY` or `ANTHROPIC_BASE_URL`. In the Anthropic C# SDK the manual route assigns properties inside braces right after `new()`:

```csharp
using Anthropic;

AnthropicClient client = new() { ApiKey = "my-anthropic-api-key" };
```

That syntax is a C# object initializer, applied here to `AnthropicClient`.